A user might assume that Discord's own controls are enough to limit access to a bot connected to Claude Code. Two such controls do gate reach: the Public Bot toggle and the requirement that a person share a server with the bot. Even so, the Discord plugin's position is that they do not replace a locked allowlist of permitted senders. That caution appears in the plugin's `/discord:configure` skill.